`thread_unsupported_request` is a message thread error code (beta, Messages API) that either a create request or a continue request can return in `error.details.error_code`. Hand-written thread code answers it by giving up on threads for that conversation: the failed turn is sent without `thread`, and so is every turn afterward. In this Python handler around a create request, `error_code` reads that field and `threaded` is the per-conversation switch.

```python
except anthropic.APIStatusError as e:
    if error_code(e) != "thread_unsupported_request":
        raise
    threaded = False
```